**Q: Which eval framework do I have to adopt before testing my Claude app? I assume I'll also need to convert my test cases to some standard schema.**

None is required, and no conversion is needed. An eval for a Claude application comes down to input examples, a runner that sends each input through the app, and a way to grade each output. That doesn't call for adopting a framework, restructuring your repo, or expressing inputs in a particular schema. The runner is usually a plain Python script, though a CLI, a pytest suite or whatever suits your stack works too. Look at how your codebase is already organized and fit the eval into it. The codebase shouldn't have to change shape to accommodate the eval.